Running `kubectl logs` by hand, pod after pod, is too slow for a trivia app's engineer who suspects a break-in and has a minute at most for evidence.

For a Claude Enterprise MCP tunnel installed with Helm, the compromise response gathers the logs in one loop:

```bash
for p in false true; do
  (umask 077; kubectl logs -n mcp-tunnel -l app.kubernetes.io/instance=mcp-tunnel --previous=$p \
    --all-containers --prefix --timestamps --tail=-1 --ignore-errors --request-timeout=20s >> ~/tunnel-logs.txt)
done
```

The label `app.kubernetes.io/instance=mcp-tunnel` picks the pods. The loop executes twice, with `--previous` set to `false` and then `true`, and both passes run under `umask 077` and append to `~/tunnel-logs.txt`. An install with another install name uses that name in place of `mcp-tunnel`, and each further install needs its own file name. The file can hold sensitive data, so the engineer copies it to a safe system without delaying the next step.